A long pause between two Claude Messages API requests can leave nothing to compare the second one against. The record of the first request lasts only a short period before it expires, and after that its response `id` finds no match when supplied as `previous_message_id`. That record is the fingerprint used by cache diagnostics, the feature that explains prompt cache misses by locating where consecutive requests diverge. Keeping the compared requests close together in time avoids this retention limit.